Direction, context and flexibility are the requirements of a prompt for a customer support agent on the Claude API. Claude needs enough direction and context to respond appropriately, and it needs enough flexibility to cope with a wide range of customer inquiries. In Anthropic's car insurance example, a system prompt describes the assistant's role and blocks of static text supply company and coverage information. The same prompt must still leave Claude room to handle the many different things that customers ask about their insurance.